**I thought tap mode in Claude Code meant Space always starts recording. Mine just inserts a space. Bug?**

Usually that's intended. In voice dictation's tap mode, the first tap of `Space` starts recording when the prompt input is empty, which lets you keep typing ordinary spaces while composing a message. With text already in the prompt, `Space` types a space, unless you are resuming a recording that stopped by itself. Send or clear the prompt first, then tap to record.

When the prompt is already empty and `Space` still produces a space, run `/voice tap` to turn on tap mode.